**Q: Our API's file endpoint redirects to object storage. Can I hand Claude that endpoint as the download link from my connector?**

No. The `url` in a download target has to be the address that responds with the file itself, and a redirect fails the download. Have your MCP server request the file from your API without following the redirect, then give Claude the storage address that the `Location` header names. That address has to be on an approved host. Don't follow the redirect yourself, because doing so can use up a single-use URL.

Before you create the URL, check that the user can read the file. Download targets go in the `downloads` array under `_meta["io.modelcontextprotocol/files"]`, part of an experimental MCP extension that Claude connectors use for file transfers.